Planning a research task, checking the results and writing the synthesis are where a large coordinator model's tokens should go in a Claude Managed Agents (beta) multiagent session. Searching sources, reading them and pulling out the relevant parts is a different kind of job, heavy on input tokens and light on difficult reasoning. A coordinator on `claude-opus-5-6`, for example, can leave that reading to an agent on `claude-haiku-5-5`. The resulting arrangement is a cheaper worker agent added to the coordinator's roster, its list of agents available for delegation.